# The shape of an Activity in the Compliance API Activity Feed

The Activity Feed, served at `GET /v1/compliance/activities` in Anthropic's Compliance API, returns a `data` array in which each entry is an Activity, the record of one event. All Activities share six top-level fields. The `id` is a string that identifies the activity uniquely, and `created_at` is an RFC 3339 string giving the moment it occurred. The `type` names the kind of event, for example `claude_chat_created`, while `actor` describes who or what performed it. The remaining two, `organization_id` and `organization_uuid`, place the event in an organization. Further fields depend on the type: chat events carry `claude_chat_id`, and file events carry `claude_file_id`.

Both organization fields can be `null`. Ordinarily `organization_id` holds the organization where the activity took place. Events tied to no organization, such as activities that belong to a member's account, leave it `null`. The feed also copies some activities to linked organizations, and on such a copy the field names the organization that received it. `organization_uuid` follows identical scoping and expresses it as a UUID.

The `actor` is a discriminated union, meaning that its own `type` value decides which other fields accompany it. Seven actor types are documented: `user_actor`, `api_actor`, `admin_api_key_actor`, `unauthenticated_user_actor`, `anthropic_actor`, `system_actor` and `scim_directory_sync_actor`. A parser therefore reads `actor.type` first and only then reaches for a field such as `user_id` or `api_key_id`.

New activity types ship over time. A handler keeps working through those releases when it passes along any `type` or `actor.type` value that it does not recognize and ignores fields that it did not expect.